**Is it safe to delete the old "still running" notice?**

That depends on what else remains. Say your application compacts a Claude Messages API conversation in which a build was reported as running and later reported as finished. If the finished report is still in the history, the original call and the first notice have to stay with it. If the build hasn't ended yet, nothing about it may go: keep the call and all its results. These are the async tools rules for keeping a call in `messages`.